**Which fields are in the response when a federation issuer is archived?**

*I'm mapping the response to a struct in our tooling. What keys should I expect when archiving a workload identity federation issuer succeeds?*

A 200 from the Claude API's beta endpoint `POST /v1/organizations/federation_issuers/{federation_issuer_id}/archive` returns the issuer with `type` set to `"federation_issuer"`. The fields that identify it are `id`, `name` and `issuer_url`. Three pairs hold a timestamp and an actor ID: `archived_at` with `archived_by_actor_id`, `created_at` with `created_by_actor_id`, and `updated_at` with `updated_by_actor_id`. The remaining fields are `check_jti`, `max_jwt_lifetime_seconds`, `jwks`, `jwks_polling_disabled_at` and `poll_status`. Both `jwks` and `poll_status` are nested objects, while `check_jti` appears as a boolean and `max_jwt_lifetime_seconds` as a number.